**Q: Hi all, first week with Claude. I'd love to see what requests my Python app is sending. Does the Anthropic SDK have logs I can switch on?**

It does. The Anthropic Python SDK logs through Python's standard library `logging` module, and you enable it with the environment variable `ANTHROPIC_LOG`, set to either `debug` or `info`.

At the `info` level, the SDK writes one log line for each request. This command selects the `debug` level:

```bash
export ANTHROPIC_LOG=debug
```

Use the value `info` in the same command if a line per request is enough. The `debug` level also records request bodies, which puts your prompts in the logs, and those logs can include credentials, so keep them private.